A runbook at a ferry line needs one copy-and-paste HTTP request that lets the delay-complaints agent reach a ticketing MCP server without a stored secret. The vault already exists.

That request adds a `wag` credential for workload authorization grants (WAG), a by-request beta in Claude Managed Agents. With cURL, after substituting the vault ID, server URL, and scopes:

```bash
curl --fail-with-body -sS \
  https://api.anthropic.com/v1/vaults/vlt_011CZkZDLs7fYzm1hXNPeRjv/credentials \
  -H "Authorization: Bearer $(ant auth print-credentials --access-token)" \
  -H "anthropic-version: 2026-10-21" \
  -H "anthropic-beta: managed-agents-2026-04-01" \
  -H "content-type: application/json" \
  -d '{
    "display_name": "Tickets",
    "auth": {
      "type": "wag",
      "mcp_server_url": "https://mcp.example.com/mcp",
      "scope": "tickets:read"
    }
  }'
```

The `Authorization` header here uses a token from CLI sign-in. Any supported credential works in its place, which includes Workload Identity Federation and a Developer API key. Admin API keys aren't supported.